**Choosing how to share a finished Claude plugin by audience**

The intended audience points to the way of sharing a Claude plugin, a folder of skills, connectors, commands and agents. Members of a Team or Enterprise organization can get it from an Owner, which is distribution through the organization. People you pick yourself can be handed the URL of a Git repository containing `marketplace.json`, which is your own marketplace. To be found by people on Free, Pro, Max, Ultra, Team and Enterprise plans on claude.ai, the plugin goes into Anthropic's directory.